**Streaming tool arguments from a `@beta_tool` function**

*Claude API, Python SDK, tool runner. My tool takes a long block of text as an argument. How do I make that argument arrive while Claude is still generating it?*

Declare the tool with `@beta_tool(eager_input_streaming=True)`. Eager input streaming means that a tool's input streams as it is generated. For tools used with the beta tool runner, `client.beta.messages.tool_runner(...)`, the decorator argument is where you switch it on, and you pass `stream=True` to the runner so that each turn yields a stream.

```python
@beta_tool(eager_input_streaming=True)
def write_file(path: str, contents: str) -> str:
    """Write text to a file at the given path"""
    ...
```

With eager streaming on, the server no longer validates the tool input.